**I've used a few database integrations, and they often won't let you drop a whole database. Am I correct that the Zite plugin for Claude is the same?**

Yes, going by the tools it lists. The Zite plugin for Claude provides three tools at the database level: `list_databases`, `get_database` and `create_database`. By their names, these list the databases, fetch one, and make a new one. No tool in the list deletes a database, and none updates one either. Tables are treated differently in the same plugin: its list includes `update_table` and `delete_table`, but there is no matching pair for databases.